**`anthropic.model_request` spans and session token totals**

`anthropic.model_request` is the Claude API span for one model call inside a Managed Agents turn, and it holds the `gen_ai.usage.*` attributes. Adding those attributes across a session's `anthropic.model_request` spans gives the session's token total. Sessions that use outcomes also need their `anthropic.session.outcome_evaluation` spans included in the sum. The enclosing `anthropic.session.turn` spans have no usage attributes, so summing over the trace does not count a call twice. Delivery can duplicate or drop spans, so use the Usage and Cost API for accounting. API tracing is in beta.